**A course for both new and existing Claude users**

One employee has yet to send Claude a first message and wants guidance until using it each day feels comfortable. A colleague already uses Claude but would like an organized walk through projects, artifacts, skills, Connectors, Enterprise Search, and Research. Both fit the audience of the same Claude Academy course, which is meant for anyone starting out with Claude at work. That course is Claude 101.